**You're a Console Admin but can't find your connector**

Being Admin in the Claude Console organization is only half of what's needed; the same Claude account must also have a role that manages the listing in claude.ai. If both roles are in place, look at the listing. It should be published, marked **Verified**, limited to a single server address, and set to **Always required** for **Authentication requirement**. The connector also shouldn't show a form in Claude before it connects. A gap in any of these can hide the connector or its test button under **Connectors** in your OAuth app's settings, for the beta feature sign-up from your connector.